**`working directory no longer exists or is not accessible` in Claude Code**

This error means the directory in which you started a background session, for example with `/background` or `claude --bg`, was removed while the session was still starting. Claude Code doesn't start the session and names the missing path:

```text
Couldn't start a background session (working directory no longer exists or is not accessible: /tmp/demo)
```

Recreate the directory named in the message, or dispatch from one that exists, and try again.